Rafael handles finance for a software company that has negotiated a discount. He sees an agent session hit its $5 spending cap, yet the actual charge for it came in under $5, and he suspects a billing error.

Nothing is wrong. In the Claude API's beta Managed Agents, a deployment created with `POST /v1/deployments` can carry a `budget` whose `max_list_cost` is the maximum list cost a session may accrue:

```json
{
  "budget": {
    "type": "limit",
    "max_list_cost": {"amount": "500", "currency": "USD"}
  }
}
```

The amount is in cents, so "500" is $5. The cap is measured at list price regardless of any negotiated discount, which means it fires at or before the point where the actual charge reaches that amount. Rafael should therefore choose the figure in list-price terms, not discounted ones.